**Q: Large Etsy shop here. Can SEO Optimize Listing for Etsy do bulk edits, and do I see them first?**

It can, through a skill named `optimize-many-listings`. This skill in the Claude marketplace plugin SEO Optimize Listing for Etsy improves the titles, tags and descriptions of many Etsy listings in one go. You do see the edits first: the skill's description says there is a preview and an approval before changes go to Etsy. It is intended for when a seller wants to optimize several listings, one section of the shop, or the whole shop.